Drift figures that are all wrong in the same direction can come from scoring a household against a target whose weights total zero. That can happen with no error at all: when a firm isn't entitled to a BlackRock Advisor Center model, the holdings read on it is described as returning nothing, with ordinary-looking metadata, instead of failing. Confirming that the model really has holdings before any scoring is the guard. The description and the check both come from Step 3 of the portfolio-rebalance-review skill in Anthropic's Claude for Financial Advisors plugin.